**Q: I've got a couple of helper functions in my app that I'd love Claude to be able to call. Do I really need to build and run a whole separate MCP server program just for those? It feels like overkill.**

A separate program isn't needed. The Claude Agent SDK offers what it calls an SDK MCP server, which lets you define custom tools directly in your application code instead of running another server process. It executes within your SDK application. That makes it the fit when you are the one building the tools. The other MCP transports cover servers that come with their own setup: stdio when you're given a command to run, and HTTP or SSE when you're given a URL.